**Keeping safety records in your own cloud account**

A developer at an energy trading software company wants Claude Fable 5.2 for a market analysis tool, with the stored safety copies of prompts and responses sitting in the company's cloud account.

Customer-owned storage, part of Enterprise Frontier Safeguards (EFS), does this. EFS is a beta Zero Data Retention offering on Claude Platform for eligible organizations. The company supplies a bucket in its own cloud account, and that bucket receives Sealed Safety Data: prompts, responses and model reasoning, encrypted in Anthropic's format. Anthropic doesn't retain the prompts and responses.

The bucket can't double as a debugging log, because the team can't read Sealed Safety Data even though it owns the storage. Anthropic doesn't charge for EFS, while the cloud provider bills for storage as usual, including reads, writes and data egress.